`search_workflows`, `get_workflow_details`, `execute_workflow`, `get_execution` and `search_executions` are five tools in the n8n plugin for Claude, which connects Claude to a user's n8n instance. Together they cover finding, inspecting and running workflows. The first searches workflows, the second gets a workflow's details, and the third executes a workflow. The last two deal with executions, meaning the runs of workflows: one gets an execution and the other searches them.

```
search_workflows
get_workflow_details
execute_workflow
get_execution
search_executions
```